**I trade a little on the side and have a few rules I'd describe in plain English. Is there a Claude plugin that would let me test them, ideally on years the rules haven't been exposed to?**

QuanterLab fits that description. It is a plugin listed in the Claude marketplace on claude.com, and according to its listing it lets you test trading rules written in words. The listing also says that it can check those rules on years they never saw, which is the second thing you asked for. One condition applies: the QuanterLab plugin does this work through your QuanterLab account.